**Q: Nobody in our Claude for Government organization can even sign in, and Readiness shows "Activate the organization" as not done. Can I work on the other items while I figure out how to reactivate it?**

No, and reactivating it isn't something you do yourself. An unfinished **Activate the organization** check on the Readiness page means the organization has been deactivated. Anthropic is the party that clears this check.

While the organization is inactive, two things hold. Its members cannot sign in, which explains what you're seeing. In addition, none of the other readiness checks can be cleared, so items such as seats, models, or products have to wait until Anthropic has activated the organization again.